"Multiple servers" and "Images" are two items among the key features of the MCP connector, which is in beta on Claude Platform. The first means that a single Messages API request can connect to more than one remote Model Context Protocol (MCP) server. The second means that MCP tools can deliver images, with charts and screenshots as typical cases.